**Q: Building a config table for Claude Sonnet 4.6. Which effort level goes with which kind of route?**

Effort (`output_config.effort` in the Messages API) sets how many tokens Claude spends, and the guidance for Claude Sonnet 4.6 covers four levels:

- `low`: high-volume or latency-sensitive routes, such as chat and non-coding work where fast turnaround comes first.
- `medium`: the recommended level, with the best balance of speed, cost and performance for most applications. It suits agentic coding, tool-heavy workflows and code generation.
- `high`: complex reasoning and tasks where quality counts for more than speed or cost.
- `max`: tasks that need the absolute highest capability, with no constraints on token spending.

A request without a value runs at `high`, the default, so write the level into every route to avoid unexpected latency.